The Pulumi plugin for Claude includes these skills: `cloudformation-to-pulumi`, `package-usage`, `provider-upgrade`, `pulumi-arm-to-pulumi`, `pulumi-automation-api` and `pulumi-best-practices`. Two of them handle migration into Pulumi, one from AWS CloudFormation and one from Azure ARM. The others deal with tracking package versions across stacks, upgrading providers, running Pulumi programmatically, and writing, reviewing or debugging Pulumi programs.